**Keeping reminders fresh in very long Claude conversations**

Very long conversations sometimes need reminders so that Claude has refreshed context and stays in role. With Claude 4.6 and later models and Claude Mythos Preview, place those reminders in the user turn, since a prefilled partial message in the last assistant turn returns a 400 error. Builders of more complex agents have two further options. One is a tool that holds the context, offered or encouraged according to a heuristic like turn count. The other is adding it during context compaction. This practice goes by the name context hydration.